**Q: I'm new to AI-assisted security work. What are the stages of Anthropic's "find-and-fix loop"?**

Anthropic's May 27, 2026 guide "Using LLMs to secure source code" distills six steps from the teams that were finding and fixing the most vulnerabilities:

1. **Threat model:** decide what counts as a vulnerability before you start scanning.
2. **Sandbox:** build an environment that isolates agents and proves exploits.
3. **Discovery:** have models look for vulnerabilities in your source code.
4. **Verification:** independently confirm which findings are actually exploitable.
5. **Triage:** deduplicate findings, assign severity and prioritize what needs fixing.
6. **Patching:** apply the fix, confirm the vulnerability is nullified and search for variants.

Anthropic describes the practice these teams converged on as a variation of existing best practices.